`client.messages.count_tokens` in Anthropic's Python SDK counts the input tokens of a Claude message containing an image when the image arrives as base64. The user message carries an `image` content block whose `source` has `type`, `media_type` and `data`:

```python
import base64
import httpx2

image_url = "https://platform.claude.com/docs/images/vision-example.jpg"
image_data = base64.standard_b64encode(httpx2.get(image_url).content).decode("utf-8")

client = anthropic.Anthropic()

response = client.messages.count_tokens(
    model="claude-opus-5-6",
    messages=[
        {
            "role": "user",
            "content": [
                {
                    "type": "image",
                    "source": {
                        "type": "base64",
                        "media_type": "image/jpeg",
                        "data": image_data,
                    },
                },
                {"type": "text", "text": "Describe this image"},
            ],
        }
    ],
)
print(response.json())
```

This request returns `{ "input_tokens": 1028 }`.